Version 0.33.0 of `@anthropic-ai/bedrock-sdk`, Anthropic's TypeScript Bedrock SDK, was released on 2026-08-19. It recorded that the Files API and the Skills API had become generally available (GA). The same release added two toolsets, one for computer use and one for browser use.